Marcus leads four engineers at a small software agency and has asked them to study the Model Context Protocol (MCP). His current way of checking progress is a shared spreadsheet where each person ticks a box, plus a few questions he makes up himself on Fridays. He would prefer training that comes with its own check at the end.

The Claude Academy course "Model Context Protocol: Advanced Topics" closes with a part named "Assessment and next steps". It includes "Assessment on MCP concepts", which is a quiz, and a completion badge. This final part comes after the two teaching parts, "Core MCP features" and "Transports and communication".

Marcus can assign the 11-lesson course, have each engineer work through sampling, notifications, roots, JSON message types and the transports, and then point them to the quiz in place of his Friday questions.